**Q: Upload size cap for Claude: API vs claude.ai?**

The Claude Cookbook's retrieval augmented generation guide, published July 2, 2024, recorded two different limits in the reference answer of its evaluation: 5MB for uploads through the API and 10MB for uploads on claude.ai. The claude.ai figure was twice the API figure, so a file accepted in the app could still exceed the API limit. Those numbers came from the Claude documentation of mid-2024, which the guide used as its knowledge base, so treat them as the limits stated at that time rather than as a guarantee of the limits in force today.